`handoff_request` is what the `market-researcher` managed-agent template in Anthropic's anthropics/financial-services repository emits when a single name surfaced in its ideas shortlist needs to be modeled. The request is addressed to `model-builder`. The repository's script `scripts/orchestrate.py` then routes the request as a new steering event, which is how the modeling of that one name passes to `model-builder`.